Anthropic's usage and cost reports supply half of a free cost-per-task baseline for a Claude API project: the dollars. They do not supply the other half, the number of tasks that spend paid for. That denominator has to come from the developer or from the application's own logs. With both in hand, the `/claude-api cost-optimize` workflow computes the baseline from history, with no paid run, and does so per traffic class (for example, an interactive path separately from a nightly job).